**Five misconceptions about per-session self-hosted sandboxes in Claude Managed Agents**

Claude Managed Agents is in beta. These corrections concern giving each session its own self-hosted sandbox, mostly with Anthropic's `cma-sandboxes` Helm chart.

**"The Helm chart is the only route."** Three setups exist. With the chart, Anthropic's dispatcher claims work and starts a pod per session on your Kubernetes cluster. With a spawn script, the `ant` CLI claims work and calls your script, which can launch a sandbox on any platform. With the SDK poller, code you write does both the claiming and the launching.

**"When an idle pod stops, the files are gone."** The chart stops a pod once its session has been idle for 30 minutes, the default of `sandbox.idleTimeout`. The `/workspace` volume is kept until the session ends. All of a session's messages go to that session's sandbox, and the next one brings up a pod on the existing volume.

**"Chart pods can do everything an agent is configured for."** They run the `ant` CLI worker. Memory stores work with the default sync settings; custom tools are unsupported.

**"Self-hosting means Zero Data Retention."** Managed Agents isn't eligible for Zero Data Retention (ZDR). The one exception is self-hosted Managed Agents under Legacy ZDR. Sessions are stateful resources whose transcripts stay until you delete them.

**"`helm uninstall` cleans everything up."** Run alone, it deletes the network policies while the sessions' sandboxes keep running, now unprotected by those policies. Stop the dispatcher and delete the sandboxes beforehand, following the order under Removal in the chart's install guide.